**Pause agent** has three effects on an agent flagged by risk detection in Claude Managed Agents. It stops every running session of the agent, it blocks new sessions from starting, and it ends the sandboxes of all the agent's sessions. The sandbox effect lasts beyond the pause, because resuming the agent does not restore the sandboxes.